Five sample chats for a kayak rental assistant are scattered across separate Python variables, each labeling the speakers differently. Anthropic's customer support agent guide shows one consistent layout for a Claude support prompt. All five exchanges go into a single `EXAMPLES` string. Every exchange is enclosed by numbered tags such as `<example 1>` and `</example 1>`, the customer's words follow `H:`, and the assistant's reply follows `A:`. The car insurance example, which uses Claude Opus 5.6, starts the string with an introductory line; only its second exchange is reproduced here:

```python
EXAMPLES = """
Here are a few examples of how you can interact with customers:

<example 2>
H: Hi, what are your business hours?

A: Our business hours are Monday to Friday, 9 AM to 5 PM EST.
If you have any questions or need assistance, feel free to reach out during those times.
How else can I assist you today?
</example 2>
"""
```

The kayak developer merges the variables, numbers the tags 1 through 5, and standardizes the speaker labels.